A developer maintaining a podcast-transcript summarizer finds that the IAM roles letting Anthropic reach her Amazon S3 bucket have vanished. She originally provisioned the bucket with Terraform, and she considers copying the file into a new directory on her laptop and applying it there.

With Enterprise Frontier Safeguards (EFS) customer-owned storage, in beta on Claude Platform, removed roles must come back exactly as they were, so the repair repeats the original run. The header of the bucket's Terraform file contains the apply command. She should run that command again in the same folder she used before, with the same region and the same values. A new directory doesn't meet that condition. If the original folder is gone, for example because it lived on a retired machine, she should contact her Anthropic account team at once.